Porting refusal-handling code from one Claude SDK to another calls for a lookup, because the piece that falls back on the client differs by programming language. That piece is middleware, and it has names and options in each SDK. Its purpose is to let another model take over a request that Claude refused. On Claude Platform this SDK middleware approach is called client-side fallback, and a dedicated reference lists the names, options and language differences.